No exception, warning or failed call tells a Claude API developer that a marked prefix fell under the model's minimum cacheable length. The marker is accepted and nothing gets stored. For instance, an 800-token prefix with `cache_control` sent to Claude Opus 4.8, whose minimum is 1024 tokens, produces an ordinary response without creating a cache entry. The trace it leaves is `cache_creation_input_tokens: 0`, so a short prefix is one explanation to rule out whenever that value appears.